A theater's box office staff have Claude move seat bookings, and a developer wants to review each move. His draft reads `messages[0]` for the action and hunts through the same request for the staff member's question, which isn't there.

The theater uses Inference hooks, available only to Claude Enterprise organizations. In a tool call frame, the request seeking a verdict on Claude's tool calls, `messages` holds just the `assistant` message Claude produced a moment ago. It contains any `text` blocks plus one `tool_use` block per listed call, in the order produced. The earlier conversation is omitted because the prompt frame sent before that model call already carried it.

Index 0 is fragile, since the protocol may later place earlier messages in front. Reading the last entry stays correct, as in this Python:

```python
latest = frame["messages"][-1]
calls = [b for b in latest["content"] if b["type"] == "tool_use"]
```